**`compact_20260112` with the Python tool runner**

`compact_20260112` is the edit that enables server-side compaction at a token threshold, and it goes in the request's `context_management` parameter. For the Claude API's Python SDK in v1.0 and later, it is the recommended way to compact while using the tool runner, since those versions do not support client-side `compaction_control`, the beta option that has the SDK summarize and replace history locally. The edit works alongside the Python tool runner, and compaction then takes place on Anthropic's servers.